A PDF that resembles a published textbook page, with colored boxes and precise equations, begins as a plain-language request. A math professor, for instance, explains that handwritten integration notes need to become professional course materials, lists the notes and a typed topic outline as inputs, and asks for a professional-looking LaTeX document converted to PDF. Describing the desired materials this way, based on one's own notes and course objectives, is how an educator sets Claude to work on them.